# Decision Guide: Matching a Zoom API Symptom to Its Fix

The partner-built Zoom plugin in the anthropics/knowledge-work-plugins repository includes a common-fixes table for Zoom REST API failures. Each of its six rows names a symptom, the thing to check, and the fix.

**Is the status 401 Unauthorized?** Check whether the token has expired, and refresh the access token.

**Is it 403 Forbidden?** The plugin's table points to scopes. Add the required scopes in the app config.

**Is it a 404 saying the user was not found?** Review how the request uses the `me` keyword, which takes the place of a user ID in the URL path. A User OAuth app should use `me`, as in `https://api.zoom.us/v2/users/me`.

**Is it a 404 saying the meeting was not found?** Check the encoding of the meeting UUID. A UUID that starts with `/` must be double-encoded, meaning it passes through URL encoding twice:

```javascript
const uuid = '/xyzAbC123==';
const encoded = encodeURIComponent(encodeURIComponent(uuid));
```

**Is it a 429 rate limit error?** Look at the request rate, and implement throttling.

**Is it a 400 validation error?** Inspect the request body and compare its field formats with the docs.

The status code alone settles four of the six cases. With a 404 it does not, because two rows of the table share that status and lead to unrelated fixes. Whether the missing resource is a user or a meeting decides between correcting the `me` keyword and correcting the UUID encoding.